**Q: How do I request page 3 of `tools/list` in MCP? I can't find a `page` or `offset` parameter.**

You won't find numbered pages, because the Model Context Protocol (MCP) uses an opaque cursor-based approach to pagination instead. A cursor is an opaque string token that represents a position in the result set. "Opaque" means that your client doesn't interpret it and only hands it back to the server. To reach the third chunk of tools, send `tools/list` with no cursor, take the `nextCursor` value from the response, send it as `cursor` in the next request, and repeat once more with the new `nextCursor`.